# How to include the policy contents in Claude Code's managed settings event

Claude Code v2.1.274 or later logs the OpenTelemetry event `claude_code.managed_settings_resolved`, which records the managed settings (your organization's policy) that a session resolved. Out of the box it lists the managed sources and the state of the policy helper, and it omits the settings themselves. These steps add them, assuming that event export to your backend is already configured.

**1. Set the variable.** With `OTEL_LOG_MANAGED_SETTINGS=1`, the event gains two attributes: the redacted `managed_settings.settings` and the digest `managed_settings.resolved_sha256`.

```bash
export OTEL_LOG_MANAGED_SETTINGS=1
claude
```

**2. Choose a location that Claude Code honors.** The launch environment, as above, works. So does the `env` block of managed settings, of user settings, or of `--settings`. Project settings and local settings have no effect for this variable, since a cloned repository is able to write them.

**3. Consider server-managed settings for a fleet.** Delivering the variable that way doesn't bring up the security approval dialog. All it does is attach the organization's own redacted policy to an event the organization already receives.

**4. Check the backend.** Expect the event at these moments:

- once when the session starts;
- again whenever the managed settings or the policy helper's state changes during the session;
- when Claude Code refuses to start or ends the session for one of the reasons listed by the `error.type` attribute.

The last case has an exception. Claude Code doesn't export the refusal event from an interactive session in a folder that hasn't been trusted.